A solar installer opens a claude.ai project for each rooftop job and archives it after the final inspection. The developer's labeling script has an `if archived: skip` branch, written on the guess that those projects are off limits, so finished jobs never show their codes in the audit sheet.

That branch can go. The Admin API project tag endpoints, in beta for eligible Claude Enterprise organizations, treat an archived project like any other for both reading and setting tags, the labels that cost reports group by. This Python SDK call is the same in either state:

```python
import anthropic

client = anthropic.Anthropic()

client.beta.organization.apps.projects.tags.update(
    "claude_proj_01KGp4eZNug9ri4kE35RSppq",
    tags={"cost_code": "CC-4410"},
)
```

One limit still applies: a tag counts in reports only from the time it's set, so tagging a finished job doesn't relabel its earlier usage.